**Uploading files to Claude without Node's `fs`**

*My code sticks to web-standard APIs. Is a file stream the only thing `client.files.upload()` takes?*

No. In the Anthropic TypeScript SDK, an `fs.ReadStream` from `fs.createReadStream()` is one of four accepted forms for `file`. The other three are a web `File`, a `Response` from the built-in `fetch`, and the value returned by the SDK's `toFile` helper, which wraps data such as a `Buffer` or `Uint8Array`.

```typescript
// Web File
await client.files.upload({
  file: new File(["my bytes"], "file.txt", { type: "text/plain" })
});

// Content at a URL
await client.files.upload({ file: await fetch("https://somesite/file") });
```

A `File` or `Response` passed this way is sent with the content type it already has.